**Container egress policy: the gaps it covers**

An egress policy is a set of outbound rules enforced by the network of the container that runs the browser. For the SDK browser toolset (beta in Anthropic's Python and TypeScript SDKs), it closes two gaps left by the other checks. Request interception in the driver can't see every request the browser makes. The URL policy, which judges the URL in each `navigate` call from Claude, doesn't see where a hostname resolves. Enforcement in the container's network covers both.